**Structured content in place of simple text**

A developer working with Claude on Google Cloud's Vertex AI may find that an answer about a document arrives as structured content, with details on where the information was found, where plain text came back before. This more complex response shape is expected behavior. It results from enabling Claude's citations feature on the document block, written in Python as `"citations": { "enabled": True }`.